User-supplied `file_id` values are a security hole in any application built on the Claude Files API. A `file_id` identifies an uploaded file, and files are accessible across the workspace rather than scoped to one end user. If the application accepts an ID from a user, that user could read content that another user of the application uploaded. The rule is never to accept a `file_id` from end users or from other untrusted sources.